The offer letter template in the job-post-builder skill of Anthropic's Small Business plugin begins its first paragraph with the offer itself: "We are thrilled to offer you the position of **<JOB TITLE>** at <COMPANY NAME>." The next sentence starts "We were genuinely impressed by" and holds a placeholder for a brief, specific, warm note about the candidate. It then ends by saying that the employer believes the candidate will be an outstanding addition to the team.